**What the follow-up request to Claude must contain once tools have run**

Your code has executed the client tools Claude named, using the `input` it supplied, and now holds their output. The next Claude API request carries the whole conversation so far, followed by Claude's response `content` copied without edits into an `assistant` message, followed by a `user` message with the results as `tool_result` blocks. The `tools` parameter stays identical to the first request. Claude uses the results to continue its response. When the reply comes back with `stop_reason` equal to `tool_use` once more, the same cycle of running tools and returning results repeats.